**Q: Is there a Claude plugin command for keeping a product roadmap current? How do I call it?**

Yes. The Product Management plugin in Anthropic's GitHub repository anthropics/knowledge-work-plugins includes a skill named roadmap-update, which updates, creates or reprioritizes a product roadmap. You invoke it with the slash command followed by a description of the update you want:

```
/roadmap-update $ARGUMENTS
```

Here `$ARGUMENTS` stands for that description, and the skill's argument hint reads `<update description>`. The plugin is primarily designed for Cowork, Anthropic's agentic desktop application, though it also works in Claude Code. It installs with two commands:

```
claude plugin marketplace add anthropics/knowledge-work-plugins
claude plugin install product-management@knowledge-work-plugins
```